**Q: Could someone show what a real request looks like for differentiating a textbook lesson in Claude Cowork?**

Claude Academy's example, run with Claude Opus 5.5, has a teacher attach a photo of a plate tectonics spread (`tectonics-textbook-p214-215.jpg`), a standards file (`state-standards-ess2.txt`) and a roster of reading levels (`my-class-roster-levels.csv`). The teacher then asks for:

- one deck of 8–10 slides, with the diagram redrawn simply on its own slide
- three one-page reading handouts, Level A (below grade), B (at grade) and C (above), sharing concepts but differing in vocabulary and sentence length
- a 3-question exit ticket that checks the standard, identical for every student

The prompt closes by requiring the same concepts and standard throughout and asking for the vocabulary simplified for Level A.